**Is the token count in the session memory compaction example exact? I was going to reuse it to report usage.**

No, treat it as a rough approximation. The Python helper in the Claude Cookbook's "Session memory compaction" recipe (January 2026) simply divides the character count by four:

```python
def estimate_tokens(text: str) -> int:
    """Rudimentary token estimation: 1 token per 4 characters."""
    return len(text) // 4
```

Its own docstring labels it rudimentary, assuming one token for every four characters. It gives a quick sense of how large a piece of text is, but the number it returns is an estimate, not an exact token count.